**Long replies feel slow to readers**

*Our writing assistant calls the Claude API and returns five or six paragraphs at once. People complain that it's sluggish, but they need the full length. What's the first thing to try?*

Stream the request. Without streaming, a reader waits for the last piece of output before seeing any of it. With streaming, reading starts at the first visible output while the rest is still being written, so the wait feels shorter. Expect the gain mostly in perception: streaming changes how long the wait feels more than how long it is. It is meant for user-facing requests like yours. If the model thinks before answering, the stream can still open with seconds of nothing. Measure the time until users first see anything, and run your eval.